# Before and After: Claude Code 2.1.296 and 2.1.299 Compared

Version 2.1.296 was released on October 9, 2026, and version 2.1.299 on October 14, 2026.

| Area | Before | After | Version |
|---|---|---|---|
| Sonnet 5.5 cache reads in cost figures | $0.20 per million tokens | $0.10 per million tokens | 2.1.296 |
| Default limit on MCP tool descriptions sent up front and MCP server instructions | 2,048 characters | 4,096 characters | 2.1.296 |
| Published artifacts a local session watches at once | 10 | 25 | 2.1.299 |
| Bytes of @-mentioned PDFs | Kept in the session transcript | No longer kept there | 2.1.299 |

The price row covered `/cost`, the status line, `--max-budget-usd` and the SDK's cost figures, and it applied only to Sonnet 5.5. The MCP row gained an exception in 2.1.299, when text from Anthropic's first-party MCP servers at `api.anthropic.com` stopped being cut at 4,096 characters. The PDF change improved memory and disk use.

Two other changes involved prompts and messages.

- **Claude in Chrome in VS Code (2.1.296).** It started asking before browser actions in all sessions, `@browser` sessions included, matching the terminal. Allowing a site for the session ends the repeat asks.
- **Refused cloud sessions (both versions).** In 2.1.296, the errors started saying why the organization's policy couldn't be loaded and naming any API key or auth token that overrides the claude.ai login. In 2.1.299, the error for a rejected or expired claude.ai login started telling the user to run `claude auth login`.